**I have `fallbackModel` in my user settings and a different one in the repo's settings. Lists merge in Claude Code, so I get both chains joined together, right?**

Not for this key. Ordinary list keys such as `permissions.allow` are combined across Claude Code settings files, but `fallbackModel` is an ordered chain in which each entry's position carries meaning. Claude Code therefore takes the entire value from the highest-precedence file that defines it and uses nothing from the others.

In your case, shared project settings (`.claude/settings.json`) rank above user settings (`~/.claude/settings.json`), so the repository's chain is the one in effect. To use your own chain in that project, define the complete `fallbackModel` value in `.claude/settings.local.json`, which ranks above the shared project file.